**`grant_type: "refresh_token"` and the other four request fields**

`grant_type: "refresh_token"` tells `auth.claude.com` to trade a Linked billing customer's refresh token for new OAuth tokens. Linked billing uses Claude Platform OAuth, a beta service. The field goes in a JSON body POSTed to `https://auth.claude.com/v1/oauth/token`, beside `refresh_token`, `client_id`, `client_assertion_type` and `client_assertion`. That last field is the JWT that authenticates your app. In Python:

```python
request = {
    "grant_type": "refresh_token",
    "refresh_token": tokens.refresh_token,
    "client_id": "clid_01ABcDeFgHiJkLmNoPqRsTuV",
    "client_assertion_type": "urn:ietf:params:oauth:client-assertion-type:jwt-bearer",
    "client_assertion": Path(os.environ["CLIENT_ASSERTION_FILE"]).read_text().strip(),
}
```

Here `tokens` is the customer's stored token record.